**Include order for Zoom Meeting SDK headers**

Include order matters with the Zoom Meeting SDK on Linux because some SDK headers don't include their own dependencies, which leads to undefined type errors. The Zoom plugin's Linux reference gives two remedies. Standard includes such as `<ctime>` and `<cstdint>` go before SDK headers, and related SDK headers go in dependency order, for example `meeting_audio_interface.h` before `meeting_participants_ctrl_interface.h`.

```cpp
#include <ctime>
#include <cstdint>
// SDK headers follow, in dependency order
```